Test fixtures in a public library's catalog-repair bot are sorted into folders named `text_editor_20241022` and `text_editor_20250124`. A developer tidying the suite asks whether the second folder covers commands that the first lacks.

Both names are versions of Claude's text editor tool, the Anthropic-defined tool for viewing and modifying files. Version `text_editor_20250124` was optimized for Claude Sonnet 3.7, but its capabilities were identical to those of `text_editor_20241022`. Both therefore had `view`, `create`, `str_replace`, `insert` and `undo_edit`, and the fixtures exercise the same command set.

If she annotates the folders with dates, the change log entry for `text_editor_20250124` is March 13, 2025, when standalone documentation for the tool was introduced. The command set first changed afterward: `text_editor_20250429`, released April 29, 2025 for Claude 4, removed `undo_edit`.